**Q: A coworker told me to go to Settings in Claude Desktop to bring over my Claude for Government Web chats, but I can't find any way to start. What's wrong?**

It depends on what is missing. If **Settings** has no **Import & export** page, or the page says import is off, either your app is out of date or Anthropic has not yet enabled the import for your organization. Update Claude Desktop to the latest version. If that doesn't fix it, contact your administrator, who can ask Anthropic to enable it.

If the import dialog opens but has no **Sign in to Claude for Government Web…** button, Anthropic hasn't enabled the web app import for your organization. That also goes through your administrator, who can ask Anthropic to enable it.